Claude admin console collector settings (`otlp_endpoint`, `otlp_protocol`, and `otlp_headers`) are read by the Claude for M365 add-in for Excel, PowerPoint, Word, and Outlook at two moments: when it loads and when a user signs in. It waits up to 15 seconds for the answer. After a failed read, it tries up to three more times over the next two minutes. This applies to Claude Enterprise organizations, and only an OpenTelemetry collector set in the Claude admin console is read this way.